**Reading `thinking.type` support one key at a time**

A request to a Claude model can set a `thinking.type` value, and the beta Models API of the Claude platform says which of those values a particular model accepts. The results are separate per value and must be read that way. A model may, for instance, report true for `disabled` (thinking turned off) and false for `enabled` at the same time. The object that holds these per-value answers is `BetaThinkingTypes`.